**Q: So my Zoom Video SDK app logged error code 0 while joining a session, and I've been hunting for the bug all morning. A code in the error log means something failed, doesn't it?**

Not necessarily. The Zoom plugin, a partner-built Claude plugin in the anthropics/knowledge-work-plugins repository, has a Video SDK troubleshooting reference with this note under its join failures table: "Error code 0 often means success - check the SDK enum values." An enum is the SDK's set of named constants, so look up which name corresponds to 0 before treating it as a failure. The note says "often", not "always", which is why it directs developers to the enum values for confirmation.